# Questions and Answers on Getting Started with DataHub Skills

**What is DataHub Skills, and where is it listed?**
It is a plugin in the Claude marketplace at claude.com/marketplace/plugins/datahub-skills. According to its listing, it is a toolkit for DataHub development and interaction, with skills for connection setup, catalog search, metadata enrichment, lineage tracing, data quality management, connector planning and PR (pull request) review.

**How does a user connect it to DataHub?**
The `/catalog-setup` slash command does this. Besides establishing the DataHub connection, it installs the CLI (command-line interface) and configures both authentication and default scopes.

**Can it help at the start of a new connector?**
Yes, through the datahub-connector-planning skill. The skill classifies the source system and researches it, using either a dedicated agent or inline research. Its output is `_PLANNING.md`, a blueprint for the new DataHub connector that includes entity mapping and architecture.

**Which skill adds a Micro Frontend app to DataHub?**
That is datahub-mfe-configure-app, which configures a DataHub instance so that it loads and displays a Micro Frontend (MFE) app. It applies when a user wants to register an MFE with DataHub, place one in the nav sidebar or prepare MFE config for local development.

**How do the two kinds of setup differ?**
`/catalog-setup` deals with the connection to DataHub, while datahub-mfe-configure-app changes a DataHub instance's configuration so that it displays an app.